**Self-test: regions for the Messages API and Claude Managed Agents on Amazon Bedrock**

Claude in Amazon Bedrock serves the Messages API on the `bedrock-mantle` endpoint. Global routes across all available regions, and an inference profile (US, EU, JP or AU) routes within one geography.

**1. A team works in Calgary (`ca-west-1`). Can it use the US profile there?**
No. Calgary offers Global only, like São Paulo (`sa-east-1`). Global and US are both offered in `ca-central-1`, `us-east-1`, `us-east-2`, `us-west-1` and `us-west-2`.

**2. Which regions offer JP, and which offer AU?**
JP is in Tokyo (`ap-northeast-1`) and Osaka (`ap-northeast-3`). AU is in Sydney (`ap-southeast-2`) and Melbourne (`ap-southeast-4`). All four also have Global.

**3. What do Seoul, Mumbai, Hyderabad, Singapore and Jakarta have in common?**
Each has Global and no other endpoint type for the Messages API.

**4. The Messages API is available in Osaka. Does Claude Managed Agents run there?**
It does not. Managed Agents covers 14 regions: `us-east-1`, `us-east-2`, `us-west-2`, `ca-central-1`, `sa-east-1`, `eu-central-1`, `eu-north-1`, `eu-west-1`, `eu-west-2`, `ap-northeast-1`, `ap-northeast-2`, `ap-south-1`, `ap-southeast-1` and `ap-southeast-2`.

**5. Is a Global-only region always without Managed Agents?**
No. São Paulo, Seoul (`ap-northeast-2`), Mumbai (`ap-south-1`) and Singapore (`ap-southeast-1`) are Global-only for the Messages API and still host Managed Agents.

**6. Do the features missing on `bedrock-mantle` describe Managed Agents as well?**
They do not. Managed Agents on Amazon Bedrock has a separate endpoint, client, setup and permission policy defaults, and its unavailable features are listed separately.